**No migration planned, so can the prompt audit wait?**

*We're staying on our current Claude model for a while. I figured checking prompts only matters on the day you switch.*

Switch day is one of two moments. Audit now, against the model you're running today, and repeat the audit each time you change models.

The reason to do it now is that each Claude model generation responds to prompts differently. A prompt that has lived through earlier upgrades collects text aimed at models you no longer use, and that text is still in your requests whether or not another switch is coming. Auditing counts as a free win: it cuts spend without touching quality. In Claude Code, the command is `/claude-api prompt-audit`.